**What each transcript entry contains in the TypeScript Agent SDK**

Each entry read from a past session carries a role, a unique ID, its session's ID, the raw payload and two links to subagent parents. `getSessionMessages()` delivers these as a `SessionMessage` with the properties `type`, `uuid`, `session_id`, `message`, `parent_tool_use_id` and `parent_agent_id`. The payload in `message` has the type `unknown`. Roles are `"user"` and `"assistant"`, plus `"system"` if `options.includeSystemMessages` is set to `true`. Claude Code v2.1.202 or later is needed for `parent_agent_id`.

```typescript
import { getSessionMessages } from "@anthropic-ai/claude-agent-sdk";

async function payloads(sessionId: string): Promise<unknown[]> {
  const messages = await getSessionMessages(sessionId);
  return messages.map((msg) => msg.message);
}
```